**Where the "Students see" line comes from**

The teacher page produced by Anthropic's k12-lesson-differentiation skill can show a single "Students see" line carrying the student wording. It comes last, after any `stimulus` blocks and then the teacher's text as plain script. The student page draws on the same stored item, showing the `student` text first and any `stimulus` blocks after it. Both renderings come from one faceted object, `{teacher: …, student: …, stimulus?: [blocks]}`, registered under a key in the `shared` block of `differentiation.json`.